`client.messages.create` on an `AnthropicBedrock` client sends an Enterprise Frontier Safeguards (EFS) request to Claude on Amazon Bedrock from Python. It needs the latest Anthropic SDK and its Bedrock package installed. The call identifies the end customer twice, through `user_profile_id` and through the project ID header, and the client's Region is the project's Region.

```python
from anthropic import AnthropicBedrock

client = AnthropicBedrock(aws_region="us-east-1")

message = client.messages.create(
    model="us.anthropic.claude-fable-5-2",
    max_tokens=128,
    messages=[{"role": "user", "content": "Hello"}],
    user_profile_id="uprof_011CZkZCu8hGbp5mYRQgUmz9",
    extra_headers={"X-Amzn-Bedrock-ProjectIdentifier": "proj_abc123def456"},
)

print(message.content)
```